A cell therapy researcher exports a day's results from a Vi-CELL BLU cell counter and needs standard names for the columns covering who, when, which sample and how many cells.

The field classification guide of the instrument-data-to-allotrope skill (Bio-Research plugin, anthropics/knowledge-work-plugins) maps these instrument fields to Allotrope Simple Model (ASM) fields. Sample ID becomes `sample_identifier`, Analysis date/time becomes `measurement_time`, and Analysis by becomes `analyst`. Viability (%) maps to `viability`. The two concentration columns, Viable (x10^6) cells/mL and Total (x10^6) cells/mL, map to `viable_cell_density` and `total_cell_density`. The two counts, Cell count and Viable cells, map to `total_cell_count` and `viable_cell_count`. These mappings are derived from the Benchling allotropy library, and the guide says to consult the instrument's parser source code for authoritative mappings.